`unpack.py` and `pack.py` are the two scripts that the docx skill, an example in Anthropic's article on how to create Skills for Claude, uses to open and close a Word document. The first takes an office file and an output directory; the second takes an input directory and the office file to produce.

```bash
python ooxml/scripts/unpack.py <office_file> <output_directory>
python ooxml/scripts/pack.py <input_directory> <office_file>
```

In the skill's redlining workflow, the packing step appears as `python ooxml/scripts/pack.py unpacked reviewed-document.docx`, which turns the `unpacked` directory back into a .docx file.